**`data_refreshed_at` as a watermark**

`data_refreshed_at` acts as a completeness watermark for the legacy Claude Enterprise per-user cost report, `GET /v1/organizations/analytics/user_cost_report`. It records the time of the export that served the response, and any data later than that time is incomplete. For stable results, set the `ending_at` query parameter to this value or an earlier one. If a response reported `2026-09-10T08:00:00Z`, this request stays within the watermark:

```bash
curl -G https://api.anthropic.com/v1/organizations/analytics/user_cost_report \
    -H 'anthropic-version: 2026-10-21' \
    -H "Authorization: Bearer $ANTHROPIC_API_KEY" \
    -d 'starting_at=2026-09-01T00:00:00Z' \
    -d 'ending_at=2026-09-10T08:00:00Z'
```